"Who joined recently?" is the question a science museum's staff bot should answer, so that colleagues can greet newcomers to the museum's Claude Enterprise (claude.ai) organization. Its developer expected to download everyone and sort the list herself.

Sorting is unnecessary, because the Admin API returns an organization's members newest first. With the Python SDK and an Enterprise Admin API key in the `ANTHROPIC_API_KEY` environment variable, the call looks like this:

```python
client = anthropic.Anthropic()

users = client.organization.users.list(limit=20)

for user in users:
    print(f"{user.id}: {user.email} ({user.role})")
```

Each printed line shows a member's ID, email address and organization role, starting with the latest additions. The key needs the `read:members` scope. The loop keeps going past twenty people, since the SDK fetches further pages during iteration and `limit` sets only the page size.